The Disable API Key endpoint, a beta organization endpoint of the Claude API, uses the POST method and this path:

```
POST /v1/organizations/api_keys/{api_key_id}/disable
```

Its one path parameter is `api_key_id`, a string that holds the ID of the API key to turn off. API key IDs look like `apikey_01BcDeFgHjKmNpQrStUvWxYz`. The key identified in the path stays off until it is enabled again.